**Questions and Answers: Bans in the claude-code-playground Community**

*Where do bans fit among the consequences?*
The Code of Conduct of the GitHub repository anthropics/claude-code-playground lists four Community Impact Guidelines, which community leaders follow in setting consequences for violations. Correction and Warning are levels 1 and 2, Temporary Ban is level 3, and Permanent Ban is level 4.

*What conduct leads to a Temporary Ban?*
It is meant for a serious violation of community standards, including sustained inappropriate behavior.

*What must a temporarily banned person avoid?*
For a specified period, the person is barred from any sort of interaction or public communication with the community. No public or private interaction with the people involved is allowed during that time, and this includes unsolicited interaction with those enforcing the Code of Conduct. Violating these terms may result in a permanent ban.

*When does a Permanent Ban apply?*
It applies to someone who demonstrates a pattern of violating community standards. The document includes here sustained inappropriate behavior, harassment of an individual, and aggression toward or disparagement of classes of individuals. The person is permanently banned from any sort of public interaction within the community.

*What has the community pledged about harassment?*
Members, contributors and leaders pledge that participation will be free of harassment for everyone. The pledge holds regardless of race, caste, color, ethnicity, nationality or religion; sex characteristics, gender identity and expression, or sexual identity and orientation; age, body size, personal appearance, or visible or invisible disability; and level of experience, education or socio-economic status. They further pledge to behave in ways that contribute to a community that is open, welcoming, diverse, inclusive and healthy.